`AnthropicBedrockMantle` is the Python SDK client class for Claude in Amazon Bedrock, which serves the Messages API on the `bedrock-mantle` endpoint. Import it from `anthropic`, give it an `aws_region`, and call `client.messages.create`. The response's `content` is a list of blocks, and the reply is read from the first block whose `type` is `"text"`.

```python
from anthropic import AnthropicBedrockMantle

client = AnthropicBedrockMantle(aws_region="us-east-1")

message = client.messages.create(
    model="anthropic.claude-opus-5-5",
    max_tokens=1024,
    messages=[{"role": "user", "content": "Hello, Claude"}],
)

print(next(block.text for block in message.content if block.type == "text"))
```